**Q: Which Loomi Connect tools does Claude have for creating things in Bloomreach?**

Loomi Connect, the Claude marketplace plugin for Bloomreach Marketing and Search, includes these creation tools:

- `create_email_campaign`
- `create_sms_campaign`
- `create_scenario`
- `create_discovery_experiment`

Two rules govern how writes take effect. Marketing campaigns and scenarios are created as drafts, and nothing goes live until it is activated in the Bloomreach UI. On the Search side, where the write tools create or update ranking rules and A/B experiments, merchandising writes change live search configuration immediately for site visitors. In both cases Claude is limited to what the signed-in Bloomreach user is already permitted to do.